**Q: I found a "difference report" under run1-toml in Anthropic's code migration kit repo. What am I looking at?**

It is a preserved artifact from the first dogfood run of the kit in Anthropic's code-migration-kit-with-claude-code repository. That run migrated toml 0.10.2, the MIT-licensed PyPI library by uiri and contributors, from Python to TypeScript. The report, `examples/run1-toml/diff-report.md`, compares two translations of one file, `toml/encoder.py`. Translation A was made by following the migration rulebook, and Translation B was a scratch baseline that arrived at its own answers independently. A table lists each difference between them, with the relevant rulebook section or gap and a verdict backed by evidence. The folder's README describes the run1-toml files as run artifacts and says they are not runnable demos.